**`claude --debug-file` and `claude doctor` for server-managed settings**

`claude --debug-file <path>` produces a log for debugging delivery of Claude Code server-managed settings, the organization configuration fetched from Anthropic's servers. Run it, then search the log for `Remote settings`.

```bash
claude --debug-file <path>
```

`claude doctor` serves the step before rollout: use it on a test machine to validate a payload change ahead of releasing that change to the organization.